`references/review-queue.yaml` is the file that holds the supervisor review queue in Anthropic's legal-clinic plugin, where student work awaits a professor's approval. Each entry records an id, a type, the client, the student, a submitted timestamp, flags (each with a rule and a detail), a path to the document and a status. The comments below list the allowed types and statuses.

```yaml
- id: Q-001
  type: "draft"  # intake | draft | memo | status | client-letter
  client: "[name or ID]"
  student: "[name]"
  submitted: [timestamp]
  flags:
    - rule: "Court filing"
      detail: "Eviction answer — always queued"
  content_path: "[path to the document]"
  status: "pending"  # pending | approved | edited-approved | returned
```